**Q: iMessage plugin for Claude Code quits right away with `authorization denied`. Fix?**

The app that launched bun, which runs the plugin's server, is missing Full Disk Access. The Messages database `chat.db` is protected by macOS TCC, and without that permission the server exits immediately with `authorization denied`.

The first time the server reads the file, macOS shows a prompt asking whether your terminal can access Messages; click **Allow**. The prompt names whichever app launched bun, such as Terminal.app, iTerm, Ghostty or your IDE. If you clicked Don't Allow, or the prompt never appeared, grant access by hand: open **System Settings → Privacy & Security → Full Disk Access** and add your terminal.